**Architecture check: what role should OpenTelemetry play next to the Compliance API?**

*Experienced platform engineer, rolling out Cowork and Claude Code.*

Give them different jobs. OpenTelemetry (OTEL) logging for Cowork and Claude Code streams per-event telemetry to infrastructure that you operate, as activity occurs. The Compliance API works after the fact: you retrieve retained per-session transcripts from Anthropic through its session endpoints.

The two overlap, because OTEL can capture prompts and responses as well. For retrieving the content of Cowork and Claude Code sessions, though, Anthropic recommends the Compliance API. Running both doesn't leave you with separate silos, since OTEL events and Compliance API records share organization and user identifiers that you can join on.